"It says the bucket passed, but how long ago was that?" A data team lead asks this while reviewing a colleague's Terraform output for the bucket where Anthropic writes their workspace's inference data.

The answer is in `last_checked_at`, a read-only String on the `anthropic_beta_external_storage` data source in the Anthropic Terraform provider, which is in public beta. It gives the time when the bucket's latest recorded check ran, written in the RFC 3339 timestamp format. The attribute exists under `status.active`, `status.available` and `status.draining`.

The timestamp belongs with the `healthy` Boolean beside it, which reports whether the bucket passed that same latest recorded check. Since `healthy` can stay `true` after the bucket stops working, the time tells her how old the pass is. For storage in the active status, her colleague can expose it like this:

```hcl
output "bucket_last_checked" {
  value = data.anthropic_beta_external_storage.bucket.status.active.last_checked_at
}
```